**`ShoppingAgentConfig` (commerce-agents)**

`ShoppingAgentConfig` is defined in `config.py` of the `shopping_agent` package in Anthropic's anthropics/commerce-agents repository. A deployment of the shopping agent constructs one, in addition to implementing `StorefrontBackend`. The configuration holds four kinds of setting: capabilities and domain rules, the `enable_*` system switches, cart caps, and grounding lexicons. The switches are recognizable by the shared `enable_` prefix on their names.